**`openURL` command payload (Zoom Virtual Agent)**

The `openURL` command JSON payload is listed as a deprecated pattern for Zoom Virtual Agent integrations by the virtual-agent skill of the partner-built Zoom plugin, a Claude plugin in anthropics/knowledge-work-plugins. The skill traces the deprecation to sample code comments from 2024, which mark the payload as deprecated. It names other URL launch patterns as preferred, among them `window.open()` in a JavaScript context.